To begin talking with Claude from an Apple Watch, a user starts on the iPhone. Anthropic's instructions read: "To start, update Claude on your iPhone, then open Claude on your watch with your iPhone nearby." The order puts the phone update ahead of opening the watch app, with the phone kept close. That sequence is how a user gets started with Claude for Apple Watch.